A warehouse coordinator named Tomasz has just had Claude build him a tracker for supplier deliveries. It is a custom artifact, meaning an interactive page made from scratch for his request, and it saves entries. The tracker is empty, though, and the forty deliveries he already logged sit in a spreadsheet. He expects to spend the afternoon retyping them.

Claude can do the loading for him. Tomasz attaches the spreadsheet in the conversation and asks, "Load these forty rows into the tracker." This works because Claude can change the saved entries of an artifact when asked in the conversation, and filling a new tracker from a spreadsheet is one such change. The artifact must be one that saves entries, a capability that requires a paid plan.